Fine-tuning, batch inference and evaluations on the Together AI platform all fall within the stated coverage of one plugin in the Claude marketplace. So do GPU clusters, dedicated endpoints and sandboxes, along with serverless chat completions and the generation of images and video. The plugin whose listing names all of these is Together AI Skills, a set of Agent Skills for that platform.